While reviewing a teammate's cleanup script, a QA engineer, Amara, stops at one log line. The script prints "content fully removed" the moment its delete request returns a success status, and she wonders whether the status really proves that much.

It does not. The script calls the "Delete Code Artifact" endpoint in the Apps group of the Claude Compliance API:

```
DELETE /v1/compliance/apps/code/artifacts/{artifact_id}
```

A 200 response from this endpoint means the deletion is initiated and the Artifact is claimed. Removal of the content completes asynchronously, which means it finishes separately from the request and is not confirmed by the 200.

Amara asks for the log line to read "deletion initiated". She also notes in her review that the delay offers no way back: the call permanently deletes the Code Artifact and all its versions, and it cannot be undone.